A TRES Finance user working in Claude Code may know the goal without knowing which report serves it: "tax filing", "reconciliation", "month-end close" or "auditor needs proof". Another user may want to learn where certain data lives, how to get it out of TRES, or how two reports differ. Questions of both kinds, often phrased as "which report", "where can I find" or "what's the difference between", are handled by one skill in the TRES Finance plugin. That skill, tres-report-advisor, answers with a report recommendation.